**Pairing session: building `ant` from source and using its token**

Two engineers sat down at Noor's Linux workstation to get her scripts calling the Claude API.

Noor wanted to build `ant`, the Claude Platform command-line tool, from source. Tomás asked her to confirm that her Go toolchain was 1.26.11 or later, the minimum for this install. She ran:

```bash
go install github.com/anthropics/anthropic-cli/v2/cmd/ant@latest
```

Her shell could not find `ant` afterward. Tomás explained that `go install` writes the binary to `$(go env GOPATH)/bin`, which wasn't on her `PATH`:

```bash
export PATH="$PATH:$(go env GOPATH)/bin"
```

She signed in with `ant auth login`. Tomás noted that CLI sign-in suits exactly this case, work on one's own computer, and that her requests would be made as her, in the one workspace she selected.

Noor asked where to paste the token in her SDK code. It goes nowhere, Tomás said: the Claude SDKs and the CLI find the stored token themselves, and a client constructed with no arguments uses it. Java is the one to remember, where the client is created with `fromEnv()`. He added that if `ANTHROPIC_API_KEY` were set in her shell, the SDK and CLI would use that instead.

Her shell script used cURL, which needs the token passed on each request:

```bash
-H "Authorization: Bearer $(ant auth print-credentials --access-token)"
```

She suggested saving the output once and reusing it. Tomás preferred the inline form, because the token is short-lived and `ant auth print-credentials` renews it first whenever it has expired or is close to expiring. A warning that renewal failed means signing in again with `ant auth login`.